**Q: Dynamic Client Registration in MCP: still current? If not, what's the successor?**

It is Deprecated. PR #2858 deprecated Dynamic Client Registration in revision `2026-07-28` of the Model Context Protocol (MCP) specification, and the migration path is Client ID Metadata Documents.

Deprecated means that the feature is still part of the specification but is scheduled for removal. A new implementation SHOULD NOT adopt Dynamic Client Registration, and an existing one SHOULD move to Client ID Metadata Documents before the earliest removal, which is the first revision released on or after 2027-07-28. That revision only makes the feature eligible for removal. The Core Maintainers decide on the actual removal during release preparation, and it may come in a later revision.